To work with agent decisions inside Claude, a user of Actively AI's per-account agents has three tools: `get_agent_decisions`, `get_agent_decisions_sections` and `get_bulk_agent_decisions`. Agent memory is covered by four: `get_agent_memory`, `get_agent_memory_sections`, `get_bulk_agent_memory` and `search_agent_memory`. Of the two groups, only the memory one includes a tool whose name begins with `search_`. All seven are among the tools listed for the Actively plugin in the Claude marketplace.